**Three days, 90% and 50%**

Three days per month off the close on average, 90% less time on bank reconciliation, and 50% less time on reporting: these figures describe accounting teams using one Claude-powered platform. They come from Anthropic's case study of Campfire, a North American accounting software provider, and they measure the time saved by Campfire's customers. The three-day figure is an average across those customers.